**Retiring skills that look unused**

*I maintain our skill library and want to delete whatever ranks lowest in Claude Enterprise Analytics API skill usage. Our org uses customer-managed encryption keys, if that's relevant.*

It is relevant, and the ranking could lead you to delete popular skills. Under customer-managed encryption keys, the trigger decides whether a skill use in Claude Code or Cowork gets counted. When Claude invokes the skill without a slash command, the use is recorded. When a person starts it by typing a slash command such as `/skill-name`, it is not. A skill that people mostly launch by hand can therefore sit at the bottom. The gap shows up in skill usage and in the Cowork skill counts in user activity, so neither should be used to gauge how much Claude Code or Cowork is used.